Claude on Google Cloud's Vertex AI can be used by federal agencies in environments authorized up to FedRAMP High, according to Anthropic's announcement of April 2, 2025. FedRAMP is the Federal Risk and Authorization Management Program. Anthropic named four areas of use: healthcare, law enforcement, finance, and emergency services. It said agencies in these areas can use Claude while maintaining compliance requirements for sensitive unclassified data.